The haphazard selection method in the audit-support skill of Anthropic's finance plugin has three steps for picking a sample in SOX control testing. First, the tester selects items without any specific pattern or bias. Second, the selections are spread across the full period that the population covers. Third, the tester avoids unconscious bias, which the skill illustrates as always picking items at the top or always picking round numbers. The skill lives in the knowledge-work-plugins repository.